**MacOS-MCP and model choice**

MacOS-MCP, the macOS desktop-interaction server in the Claude marketplace, lists a feature called "Bring Your Own LLM/VLM", where LLM means a large language model and VLM a vision-language model. According to its listing, the server works with any language model. Visual snapshots are an optional extra: the listing says MacOS-MCP can provide them when they are needed.